# Side by side: the earlier computer use tool and the toolset

Claude's computer use tool, which provides screenshot, mouse and keyboard control of a desktop, exists as earlier beta versions (`computer_20251124` and `computer_20250124`) and as the toolset `computer_toolset_20260801`. The table compares `computer_20251124` with the toolset.

| Aspect | `computer_20251124` | `computer_toolset_20260801` |
| --- | --- | --- |
| Header | `anthropic-beta: computer-use-2025-11-24` | No beta header |
| SDK client | Beta namespace with `betas` | Standard Messages API client |
| Zoom default | Off (`enable_zoom` is `false`) | On |
| Action name | `input.action` | The block's `name` |
| Dispatch on | `input.action` | `name` plus `toolset_name` |

**Header and client.** An integration on `computer_20250124` removes `computer-use-2025-01-24` instead. The SDK setting to delete is `betas`, spelled `Betas` in C# and Go, `.addBeta()` in Java and `.add_beta()` in Rust.

**Zoom.** Because the default flips, an old entry that never set `enable_zoom` gains zoom after migration. Add `"configs": {"zoom": {"enabled": false}}` if your environment has no zoom implementation. Otherwise implement it and leave `configs` out.

**Calls.** The relevant parts of a click's `tool_use` block change from the first line to the second:

```json
{"name": "computer", "input": {"action": "left_click", "coordinate": [500, 300]}}
```

```json
{"name": "left_click", "toolset_name": "computer", "input": {"coordinate": [500, 300]}}
```

Input fields other than `action` stay as they were.

**Results.** The marker travels in both directions. Whenever your application answers one of the toolset's member tools, the `tool_result` must include `"toolset_name": "computer"`, and it may hold only `text` and `image` content.